After a crash, or after the budget has been topped up, a vouch run may hold a mix of completed, failed and skipped phases. Only the failed and skipped ones get run again when the run is resumed, while completed phases stay untouched. In the Vouch plugin from the Claude marketplace, resuming a failed or interrupted run this way is the job of `vouch-resume`.